A wedding planner named Ines is thinking of having an AI phone a few florists for her. Two things worry her. Could a call go out without her say-so? And would the florist who picks up believe a human was on the line?

The Claude marketplace listing for the Vapi plugin, which lets people build, test and manage Vapi voice AI agents from Claude, speaks to both. It says of calls made through the plugin's Vapi connector: "Calls through the connector need your approval and open by saying an AI assistant is calling on your behalf." By that account, Ines has to approve a call placed through the connector, and the florist hears at the start of the conversation that the caller is an AI assistant acting for her. The approval comes from the user, and the disclosure goes to the person being called.